Three questions structure a trade secret triage: whether the information was secret, which protective measures were taken, and whether it was misappropriated. Each one becomes its own flag group that sets out the points favoring either side, and the matter is then routed per the party's posture (senior or accused). This three-group format is the output that Claude is told to produce in trade secret mode by `/ip-legal:infringement-triage`, from Anthropic's claude-for-legal repository.